"Advancing finance with Claude Opus 4.6," Anthropic's article of February 5, 2026, included a caution alongside its product news. It said that AI for finance remains an active frontier and that users should continue to review Claude's outputs to ensure they meet their specifications. It added that, "particularly for high-stakes work, human judgment remains essential."